Claude Code has two settings that run a command to get AWS credentials for Amazon Bedrock, and they differ in whether existing credentials are tested first. One runs its command only after a check of the current credentials against STS fails, and that one is `awsAuthRefresh`. The other skips any check of the ambient credentials and runs whenever a command is configured, so expect your script to execute even if the ambient credentials still work. That unconditional one is `awsCredentialExport`.